The Bash permission changes of Claude Code 2.1.232 were partly undone one day later in version 2.1.233 (August 14, 2026). The revert covered Cygwin-style symlinks on Windows and input redirections (`< file`), with a narrower version announced for a later release. Version 2.1.233 also fixed a Windows regression from 2.1.232, in which auto mode repeatedly stopped for manual approval on ordinary Bash commands of this shape:

```
cd <dir> && <command> > file
```